**Q: I assumed that adding a plugin mid-session with `addPlugins` in the TypeScript Agent SDK only brings in its commands and subagents, and that I'd have to wire up its MCP servers myself. Is that right?**

That assumption is wrong. When you hand plugin folders to `reloadPlugins()` through `addPlugins`, the MCP servers belonging to each added plugin connect as well. To keep a particular plugin's servers from connecting, set `skipMcpDiscovery` on that folder's entry in the list. The setting is per entry, so one folder can skip its servers while another folder in the same call connects its own.

To see server status after the call, read `mcpServers` on the result, which has the same shape that `mcpServerStatus()` returns. The `addPlugins` option needs Agent SDK v0.3.301 or later and Claude Code v2.1.301 or later.